A developer at a logistics firm has built an interactive shipment table that appears inside chat, and she wants to know how much data one tool call can safely return before something cuts it off. The payload-budgeting reference of the `build-mcp-app` skill, part of the mcp-server-dev plugin in anthropics/claude-plugins-official, gives the numbers. An MCP host is the application that runs the conversation and receives tool results, and hosts cap tool-result text. According to the reference, claude.ai and Claude Desktop truncate at roughly 150,000 characters, while Claude Code caps at about 25k tokens. The two limits use different units, characters for the first pair and tokens for Claude Code, so she has to plan against the limit of each host her users work in.